**Q: Identical body, same workspace, well under 5 minutes. My `fallback_credit_token` retry still gets a 400 saying it must be redeemed by continuing the partial response. Why?**

An exact copy of the body isn't always accepted. In the beta Claude API, a `fallback_credit_token` (issued in a refusal's `stop_details`) that was minted in the middle of a server-tool loop, with partial content that could be continued, may only be redeemed with the appended-assistant form.

Retry with the same body plus one final `assistant` message. Fill it with the partial text, removing trailing whitespace from the last text block, and include the paired server-tool blocks that streamed before the refusal. Requests with `output_format` set or a forced `tool_choice` can't use the appended-assistant form.